**Planning for scale here. If our Claude API agent gains new tools and new playbooks every month, must the baseline prompt expand at the same rate?**

It doesn't need to, provided detail is loaded on demand. The fixed context, meaning what is present regardless of the request, can stay small with two features. For tools, use tool search: Claude searches the tool set and loads only the relevant schemas instead of holding all of them upfront. For playbooks, use Skills: each skill is a folder with a `SKILL.md`, its description is in context by default, and Claude reads the full file when the task calls for it. Match the feature to what is growing, with tool search for schemas and Skills for task-specific instructions.